**Reporting a bug or requesting a feature for Claude's Rust SDK**

A developer who finds a bug in the `anthropic` crate, wants a new feature, has a suggestion or just has general thoughts to share can send any of these to Anthropic the same way. During the public beta of the Anthropic SDK for Rust, Anthropic asks for such feedback as a GitHub issue, filed in the repository named `anthropics/anthropic-sdk-rust`.